**We'd like MCP servers in Claude Code to come only from plugins, with no hand-edited config files. Is there a setting for that?**

Yes. The "plugin servers only" pattern uses `strictPluginOnlyCustomization` with `mcp` in its list. Once it's set, users can't add MCP (Model Context Protocol) servers through `~/.claude.json` or `.mcp.json`, while servers from plugins still load.

One group of plugins is affected, however: skills-directory plugins stop loading as plugins under this setting. The servers that keep loading are the ones from other plugins. If your team depends on skills-directory plugins, account for that before you turn the setting on.